Before a Claude Code plugin skill is finalized, five areas deserve a check: how the skill is structured, how good its description is, the quality of its content, whether it uses progressive disclosure (core concepts in SKILL.md, detailed docs elsewhere), and testing. These five headings organize the validation checklist found in skill-development, a skill that ships in the plugin-dev toolkit from Anthropic.